Four headings organize what a user can ask for when building apps in Claude with one marketplace connector: "Create apps with natural language," "Customize existing apps," "Manage users, data, and workflows," and "Configure and publish apps." They run from making a new app to getting it ready to share. This grouping comes from the Claude marketplace listing for Jotform App Builder.